SEP-2322 (Multi Round-Trip Requests), a Model Context Protocol (MCP) proposal created on 2026-02-03, aims to significantly reduce the cost of operating MCP servers at scale in the common case. It does so by removing two requirements that arose when a server needed more input from the client in the middle of a request: a storage layer shared across server instances, and statefulness in load balancing. The current MCP specification, rather than this Final proposal, holds the authoritative requirements.